**Sending the compliance API key when listing role permissions**

To authenticate a command-line request for a role's permissions, the Claude API's curl example places the compliance API key after the word `Bearer` in the `Authorization` header. The key is read from the variable `$ANTHROPIC_COMPLIANCE_API_KEY`, and a second header supplies the version `2026-10-21`.

```bash
curl https://api.anthropic.com/v1/compliance/organizations/$ORG_UUID/roles/$ROLE_ID/permissions \
    -H 'anthropic-version: 2026-10-21' \
    -H "Authorization: Bearer $ANTHROPIC_COMPLIANCE_API_KEY"
```

With an organization UUID in `$ORG_UUID` and a role ID in `$ROLE_ID`, this command calls List Compliance Role Permissions.